**Why deleting tools ruins a preserved-thinking test**

Deleting a tool definition from captured requests looks like a way to keep the model from calling it during a replay, but it corrupts the measurement. Claude models with preserved thinking (Sonnet 5.5+, for example) bind each thinking block to the tool set present when it was produced, along with the system prompt and earlier messages. The deletion is itself an edit to that bound content, so the breaks reflect the tester's change. Every request then shows up as `tool_set_changed`.